The validation report for Grace's recipe-costing plugin came back with nothing marked **Blocking**, and she takes that as proof that restaurant owners will find the plugin useful. She is ready to submit it to the Claude plugin directory.

A clean report says less than she thinks. Validation, which runs when you select **Validate** in the developer portal's submission form, and the scan that runs after submission both check how a plugin is built. Neither one checks whether the plugin helps the people who install it. That testing is left to the developer and should happen before submitting. Grace has two things to test: the plugin's output, compared with what Claude produces without the plugin, and how the plugin loads on each surface her users will use.